When someone chats with a managed agent from Claude Desktop, the real work of running code, using tools and editing repositories takes place in a Claude Managed Agents session, away from Desktop. Desktop's Claude only passes messages along: the user's words go out through `send_message`, `wait_for_idle` blocks until the agent is done, and the agent's answer is then shown. This relay arrangement, with Desktop in front and Managed Agents behind, is the mental model of the TypeScript MCP server quickstart at `managed-agents/mcp-server-typescript` in Anthropic's claude-quickstarts repository.